**Q: What happens to workflow runs when a Claude Managed Agents session hits its spending cap? Is the work lost, and do runs even count toward it?**

Runs count. A session budget caps everything the session spends, including its workflow runs, the background programs that coordinate many agents. When the session reaches the budget, the runs pause. Raising the budget or removing it resumes the runs that it paused, with one exception: a run that an interrupt also paused doesn't resume that way.

Timing matters. The budget has to be set when you create the session, because one can't be added to an existing session. The amount is in cents, so "500" means $5.

Managed Agents is in beta, and dynamic workflows need the `multiagent_20261001` type, which isn't available on Amazon Bedrock.